Fetching an agent again gives its current `version`, and sending the update once more with that value is the way to recover a refused change in Claude Managed Agents. The order is re-fetch first and retry second. Anthropic's launch-your-agent skill for Claude Code prescribes these two steps when an agent update is rejected with a version conflict.